Anthropic's announcement of Claude Code contribution metrics, dated January 29, 2026, included a figure from the company's own engineering teams, which use Claude Code extensively. Anthropic reported that as internal adoption of Claude Code increased, it saw a 67% increase in pull requests (PRs) merged per engineer per day. The company said contribution data had helped it quantify this impact.